**Decision guide: three resources for frontend design with Claude**

Claude Opus 4.5 and Claude Opus 4.6 are capable builders of real-world web applications with strong frontend design, yet unguided models can still produce the generic look that users call "AI slop." Three resources address design work with Claude, and the choice depends on how the work is done.

**You call the Claude API and control the system prompt.** Add Anthropic's sample snippet, a block of instructions wrapped in `<frontend_aesthetics>` tags. It tells Claude that its outputs drift toward the generic and "on distribution," asks for interfaces that surprise and delight, and covers typography, color and theme, motion, and backgrounds. Some of its advice depends on the stack. For HTML, it prefers animation done purely in CSS. For React, it calls for the Motion library when that library is available. It also concentrates motion on high-impact moments, such as one page load whose elements appear in sequence through `animation-delay`.

**You want to read the complete skill definition.** The frontend-design skill is published on GitHub in the `anthropics/claude-code` repository, at this path:

```text
plugins/frontend-design/skills/frontend-design/SKILL.md
```

**You want to work interactively, outside the API.** Claude Design supplies a canvas and design tools. There, Claude generates designs and iterates on them interactively.

| Situation | Resource |
| --- | --- |
| Generating interfaces through API calls | `<frontend_aesthetics>` system prompt snippet |
| Consulting the full frontend-design skill | `SKILL.md` in `anthropics/claude-code` |
| Interactive design outside the API | Claude Design |